`web_fetch` called in parallel with a user-defined tool such as `run_command` does not run right away on the Claude API. `web_fetch` is a server tool, executed by Anthropic, while `run_command` is a client tool, executed by the developer's code. The API returns immediately with `stop_reason: "tool_use"` so that the client tool can run first. The fetch takes place only when the next request delivers the client `tool_result` blocks.